**Q: How many user profiles for Linked billing? One per customer org? What do I send?**

One for each Claude organization that will link. In Linked billing, a beta feature of Claude Platform that bills Claude API requests to a customer's Claude organization, a user profile is a record in your own organization that stands for a customer. When you create it, send a name and your own identifier for that customer in `reference_id`. A customer whose teams each have a separate Claude organization therefore needs a profile per organization, while teams sharing an organization share a profile. If you already have a profile for the customer, skip creation and link that one, provided it isn't archived.